**Q: The other side just sent our draft back covered in their markup. I'm new to Claude for Word. Can it help with that, and what form do its edits take?**

It can. As of Anthropic's changelog update of December 16, 2026, you can ask Claude for Word to work through a counterparty's markup, meaning the edits that the other party made to the document. The form of Claude's edits is tied to a mode: in tracked changes mode, each edit Claude makes comes back as a tracked change. Anthropic also calls these edits redlines. Claude for Word lists them in one place, where you review them and accept or reject each one yourself.